On Windows, a Claude Code managed settings file belongs under `Program Files`, at this path:

```
C:\Program Files\ClaudeCode\managed-settings.json
```

An older location, `C:\ProgramData\ClaudeCode\managed-settings.json`, had served as a fallback and had already been deprecated. Support for that fallback was removed outright, and Anthropic's changelog labels the removal a breaking change. It shipped in Claude Code version 2.1.75.